A university events coordinator asks her developer, Tomás, whether lectures run through their Windows meeting app can show text in two ways: typed by a hired note-taker on some days and produced by software on others. Some students also want it in another language.

According to the Windows captions guide in the Zoom plugin, a partner-built Claude plugin in Anthropic's knowledge-work-plugins repository, the Zoom Meeting SDK offers both through a single interface, `IClosedCaptionController`. The first feature is manual closed captions, where the host assigns someone to type the captions by hand. The second is live transcription, which is automatic speech-to-text with optional translation. The guide adds that both features support multi-language translation when it is enabled.

Tomás can therefore tell her that the note-taker days map to manual closed captions, the other days map to live transcription, and translation depends on being enabled.